**Q: My understanding is that the PowerPoint (By Anthropic) extension for Claude isn't a Microsoft product, even though it has PowerPoint in the name. Have I got that straight?**

Yes. The Claude marketplace listing for PowerPoint (By Anthropic) states that the extension "is not affiliated with or endorsed by Microsoft Corporation." PowerPoint is in the name because Microsoft PowerPoint is the application that the extension lets Claude control, and the "By Anthropic" label attributes the extension to Anthropic. It operates PowerPoint on macOS through AppleScript automation, after you grant explicit permission in macOS security prompts. If you describe it to colleagues, call it an extension listed under Anthropic's name that works with Microsoft's application, with no affiliation with or endorsement from Microsoft.